**I have a C# app and want it to talk to Claude. Is there an official library, or do I need to write the HTTP calls myself?**

There is an official library. The Anthropic SDK for C# gives C# applications access to the Claude API, so your code works with a client object and typed request parameters. It ships on NuGet as `Anthropic`, which is the official SDK from version 10 onward, and it requires .NET Standard 2.0 or later. After installing it, a request to Claude looks like this:

```csharp
using Anthropic;
using Anthropic.Models.Messages;

AnthropicClient client = new();

MessageCreateParams parameters = new()
{
    MaxTokens = 1024,
    Messages = [new UserMessageParam("Hello, Claude")],
    Model = Model.ClaudeOpus5_6,
};

var message = await client.Messages.Create(parameters);
```